**Claude apps gateway: identity provider requirements**

Claude apps gateway, which Claude Code users sign in to, works with any identity provider (IdP) that complies with OpenID Connect (OIDC), including Okta, Microsoft Entra ID, Google Workspace, Keycloak, Dex and PingFederate. The IdP must meet three requirements:

* It serves `/.well-known/openid-configuration`, over HTTPS in production.
* It supports the authorization-code flow.
* It returns `email`, and optionally `groups`, in the id_token, or serves them from the userinfo endpoint with `oidc.userinfo_fallback: true` set for the gateway.